**Q: Measured posture in ip-legal's cease-desist skill: what deadline, what tone?**

The deadline is the standard 14–30 days, and the tone is firm but professional. Measured is the middle of the three enforcement postures that the `/ip-legal:cease-desist` skill in Anthropic's claude-for-legal repository reads from the practice profile, the others being aggressive and conservative. In a measured cease-and-desist letter, the skill wants consequences "noted without theatrics," so they are stated but not dramatized. The letter also shows openness to discussion if the recipient responds. That differs from an aggressive letter, which often gives 7–14 days and includes no settlement softening.